Fallback models are the models that take over on Claude Platform once another model has refused a request. The takeover can require edits to the request, and Anthropic documents both which models can take over and what to change. The `speed` parameter is one example. With client-side fallback, where SDK middleware sends the retry, each entry should set `speed` to `null`, not `"standard"`. If the refused request used fast mode, an entry that omits `speed` retries at `"fast"`, which returns a 400 error on a model with no fast mode.